A payments startup already forwards its Claude audit events into a SIEM, the system where its security team collects and searches logs. Now the team will also receive records of Anthropic employees viewing its data. A developer opens tickets for a new connector, a new secret and a second export job.

Those tickets can be closed. Access Transparency on Claude Platform needs no new endpoint or credentials. Its `anthropic_access` activities appear in the existing Compliance API Activity Feed, under the existing Compliance Access Key. Audit, export and SIEM integrations already built for the Compliance API still apply, so the events arrive on the feed that the startup's pipeline reads today. Setup differs only for an organization whose Compliance API is off. That organization has to turn the Compliance API on and create a key in order to receive the events.